**Q: We turned on cloud recording in Zoom last month. I assume the recordings just sit there forever until someone deletes them, right?**

No. According to the Recording & Transcription guide in the partner-built Zoom plugin for Claude (in the anthropics/knowledge-work-plugins repository), Zoom cloud recordings delete themselves automatically. How long they last depends on your account settings, and the guide gives the range as 30-120 days. Because of that auto-deletion, the guide says to download each recording and archive it before it expires. It shows two ways to do this: download a recording as soon as the `recording.completed` webhook fires, or run a scheduled job that downloads recent recordings in a batch.